**Claude Tag API prerequisites**

The Claude Tag API manages Claude Tag in Slack, and using it depends on three things:

- **Organization type:** the API is a beta available only to Claude Enterprise organizations.
- **Key type:** requests need an Enterprise Admin API key. Keys created in the Claude Console don't work.
- **Key creator:** the organization's primary owner creates the key in claude.ai at **Organization settings > API**, the API settings page located at https://claude.ai/admin-settings/api-access.